**Finding what is broken without touching the site**

A freelance web consultant has inherited a client's beehiiv website. Readers say that some links lead nowhere, and the client suspects that search engines and AI tools barely see the pages. The consultant wants a diagnosis first, with nothing altered yet.

The Beehiiv plugin in the Claude marketplace includes `audit-website` for this job. It runs a read-only audit, meaning that it inspects the site without changing it, and the audit is scored. It checks six things: broken or disabled internal links, missing SEO (search engine optimisation) fields, navigation, redirect chains, image alt text and AI crawler visibility.

With the plugin added to Claude, she asks for an audit of the client's beehiiv website. The link check addresses the readers' complaint, while the SEO and AI crawler checks address the client's suspicion.